A ticket lands in the queue of a cloud administrator at a meal-delivery company. Developers using Claude Platform on AWS want route-planning agents that split work among themselves, notify the backend when something happens, and run their tools on company servers. She needs to know whether the platform supports this and which permissions are involved.

All three needs map to Claude Managed Agents features that reached Claude Platform on AWS on May 29, 2026: multiagent orchestration for the cooperating agents, webhooks for the notifications, and self-hosted sandboxes for running tool execution outside Anthropic's infrastructure.

Claude Platform on AWS authenticates through IAM, so the release also covered permissions. It introduced new IAM actions and a managed policy named `AnthropicSelfHostedEnvironmentAccess`. The administrator reviews those actions and that policy when granting the developers access.